# Annotated script: fetch the newest plugin archive only if it is missing

This Python SDK script uses the Plugins API of a Claude Enterprise organization, with an Enterprise Admin API key that holds `read:plugins`.

```python
import os
import zipfile

import anthropic

client = anthropic.Anthropic()
plugin_id = "plugin_01Hq3vX8kZcN2mB7pR4tY9wL"

version = client.organization.plugins.versions.retrieve(  # (1)
    "latest",
    plugin_id=plugin_id,
)
version_id = version.id
path = f"{plugin_id}_{version_id}.zip"  # (2)

if not os.path.exists(path):  # (3)
    with client.organization.plugins.versions.with_streaming_response.download(
        version_id,
        plugin_id=plugin_id,
    ) as response:
        response.stream_to_file(path)
    if not zipfile.is_zipfile(path):  # (4)
        os.remove(path)
```

**(1)** This sends `GET /v1/organizations/plugins/{plugin_id}/versions/{version}` with `latest`, which resolves to whatever `latest_version_id` identifies at request time. The object includes `id` and `manifest_version`. The step exists because the download needs a version ID. A script that has already read the plugin can take the ID from `latest_version_id` or `served_version_id` and skip the lookup.

**(2)** The plugin and version IDs together give a distinct file name. The name in `Content-Disposition` is built from the plugin's name and is not unique.

**(3)** A version's files are fixed forever, and each download is charged against the limit on read requests. A second fetch gains nothing.

**(4)** A partial transfer can arrive with status `200`, and the response does not say how large the archive is. Deleting an unreadable file lets the next run try again.

**Known gap.** The script sees only the newest version. To collect all of them, list the plugin's versions each time its `served_version_id` or `latest_version_id` has a value you have not seen, and download the ones you lack.